Having the morning production report ready before anyone requests it is the reason one workflow in Claude for Manufacturing is designed to run on a schedule. The report is rewritten overnight by the chain the plugin numbers Chain 3, and no other chain is scheduled. Claude for Manufacturing is published in anthropics/claude-plugins-official, Anthropic's GitHub repository of plugins.